Remote interviews at Priya's podcast company sometimes end with garbled sound, and the producers want to see trouble while they are still talking. Priya develops their Windows app on the Zoom Meeting SDK for Windows, where `GetAudioConnQuality` reports audio connection quality for the local user. Called with `true`, it describes the audio that the local user is sending. Called with `false`, it describes the audio being received.

```cpp
ConnectionQuality sentQuality = meetingService->GetAudioConnQuality(true);
std::cout << "Sent audio quality: " << sentQuality << std::endl;

ConnectionQuality receivedQuality = meetingService->GetAudioConnQuality(false);
std::cout << "Received audio quality: " << receivedQuality << std::endl;
```

The result is a `ConnectionQuality` enum value such as `Conn_Quality_Good` or `Conn_Quality_Bad`. The method requires at least 2 users to be actively sending audio, so two people merely being present is not the condition. This code comes from the service quality example in the Zoom plugin of Anthropic's knowledge-work-plugins repository.